**Q: My understanding is that the tfcompat breaking-change check for the Anthropic Terraform provider only fails when my branch makes a configuration invalid. Replacements and diffs in the plan are fine, right?**

No, the check is broader than that. tfcompat builds the provider from the base of your change and from the head, runs Terraform's validate and plan on the same configurations under both, and fails in three situations: the head build rejects something the base build did not, replaces something the base build did not, or changes something the base build did not. A configuration that still validates can therefore fail the check if the head build's plan replaces or changes something that the base build left alone. The `breaking-changes` CI job runs this check on every pull request to anthropics/terraform-provider-anthropic.